# Bug report: source links vanished after switching from web search to web fetch

**Component:** recipe-digest feature, Claude Messages API.

**Observed.** The feature used Claude's web search tool, and answers came with citations. After the move to web fetch, which retrieves specific URLs, text blocks carry no `citations` and the interface shows no sources.

**Tool definition in use:**

```json
{"type": "web_fetch_20250910", "name": "web_fetch"}
```

**Diagnosis.** This is expected behavior. Web search always has citations on, so the old code never had to ask for them. In web fetch they are optional and start out disabled.

**Fix:**

```json
{"type": "web_fetch_20250910", "name": "web_fetch", "citations": {"enabled": true}}
```

With that setting, Claude is allowed to cite specific passages of fetched documents, and a text block in the answer can carry entries of this shape:

```json
{
  "type": "char_location",
  "document_index": 0,
  "document_title": "Article Title",
  "start_char_index": 1234,
  "end_char_index": 1456,
  "cited_text": "..."
}
```

The two indexes mark a character range in the fetched text document, and `cited_text` holds the quoted passage. Not every text block has the array: a lead-in such as "Based on the article, " can arrive without one.

**Priority.** High. The digest screen shows API output directly to end users, and output displayed that way should include citations to the original source.

**Follow-up.** The weekly email merges Claude's output with our editors' own writing before sending. For output that is reprocessed or combined with our material, how citations are displayed should follow consultation with our legal team, so a separate ticket goes to them.